**Runbook: events that reach a running Claude agent (Messages API, mid-conversation system messages)**

A mid-conversation system message is a `"role": "system"` entry added to `messages` where an instruction starts to apply. The feature is stable on supported models such as `claude-opus-5-6`. On Amazon Bedrock's `bedrock-runtime` it works through InvokeModel only, not Converse.

**Ground rule.** Never handle an event by altering the start of the request. Prompt caching hashes `tools`, then `system`, then `messages`, and a hit needs a byte-for-byte match with a recent request up to the cache breakpoint. Append instead.

**Event: the application sees a state change.** Examples are files modified on disk, the user switching an auto-approve setting, a change in available tools, or the remaining token budget falling under a threshold. Report it with the system role so that it stands as an operator-level fact:

```json
{"role": "system", "content": "The user turned auto-approve off."}
```

**Event: the user types while tools are still running.** Hold the text until the next tool result, then relay it as a system message. On `claude-opus-5-6`, this lets Claude work the new input into its present task and avoids a switch to a fresh request. Check the model first: with Claude Sonnet 5.5 or Claude Haiku 5.5, place the words in a `text` block following the last `tool_result` of that same `user` message.

**Event: a session mode is switched.** When a mode permits a costly capability, such as launching multiagent workflows automatically, append a system message that grants standing consent. Repeat a short refresher every several turns while the mode lasts. Once the mode is turned off, append an exit notice.